**Q: What exactly changes, and what stays put, when I pick a different `display` value for thinking on the Claude API?**

What changes is visibility: `display` determines how much of Claude's reasoning you see in the response. Two things stay put. The first is the charge, because you pay for the full thinking under every `display` value, including `"omitted"`. The second is access to the raw thinking, since no `display` value returns it. Any thinking text you do see is a summary that a different model wrote from Claude's full thinking. One side effect matters for streaming: with `"omitted"`, the API sends no thinking text ahead of the answer, so a streamed answer can start sooner.